**`stop_reason: end_turn` and unlisted values**

With structured outputs in the Claude API, a `stop_reason` of `end_turn` means that Claude finished the reply, so the app can use the JSON. Three other values have their own handling: `max_tokens`, `refusal` and `schema_enforcement_failed`. Any value outside these four means that Claude stopped for another reason, and in that case the app should not use the JSON. Structured outputs is the feature in which a request sends a JSON schema for the reply to follow.